# Cleanup Exercise: Renaming Five Agent Skills

Five Agent Skills for Claude Platform have accumulated in one repository, each named by a different author in the `name` field of its `SKILL.md` frontmatter:

```text
utils
data
anthropic-helper
process-pdfs
spreadsheet-analysis
```

**Step 1: Find the names to avoid.** `utils` is vague, like `helper` and `tools`. `data` is overly generic, like `documents` and `files`. `anthropic-helper` contains a reserved word, and `claude-tools` would fail on the same grounds, because neither `anthropic` nor `claude` may appear in a name.

**Step 2: Examine the names that pass.** `process-pdfs` is action-oriented, the same pattern as `analyze-spreadsheets`. `spreadsheet-analysis` is a noun phrase, like `pdf-processing`. Both patterns are acceptable, but side by side they make the collection inconsistent.

**Step 3: Pick one pattern.** Gerund form (verb + -ing) is the suggested choice, since it clearly describes the activity or capability that a Skill provides. After reading what each Skill actually does, the maintainers rename them:

| Before | After |
|---|---|
| `utils` | `testing-code` |
| `data` | `managing-databases` |
| `anthropic-helper` | `writing-documentation` |
| `process-pdfs` | `processing-pdfs` |
| `spreadsheet-analysis` | `analyzing-spreadsheets` |

**Step 4: Check the characters.** Every new name uses only lowercase letters and hyphens. Numbers are the one other kind of character that the field permits.

With a single pattern in place, the Skills are easier to reference in documentation and conversations, easier to organize and search, and easier to understand from the name alone. The library is also simpler to keep professional and cohesive.